Before connecting Claude to ShipHero, a user needs a ShipHero account with API access enabled. The link between Claude and the account runs over the ShipHero Public API. Both the requirement and the API connection belong to ShipHero MCP, the plugin on claude.com's Claude marketplace for managing ShipHero operations from Claude.